When a member on a Team or Enterprise plan adds an MCP server directly in Claude Code, that server's skills work only if managed settings enable them for members who sign in with /login. The admin switch under Connectors does not cover such servers, because its scope is limited to the organization's connectors. That switch is named for Anthropic's beta feature, Skills over MCP, announced November 24, 2026.